A running Claude Enterprise MCP tunnel stack that uses the Helm chart's egress policy allows a forward proxy in stages. To protect the old pods' connections, which a new `anthropic` value can cut, first add the proxy as an entry in `networkPolicy.egress.mcpServers`:

```yaml
- {cidr: 10.20.0.15/32, port: 3128}
```

The `anthropic` value stays as it is until a second egress policy change. A new install skips the staging and writes the proxy's ranges and port, such as `{port: 3128, cidrs: [10.20.0.15/32]}`, directly into `networkPolicy.egress.anthropic`.